A rental-listings assistant sometimes produces no price comparison, yet its developer's logs show nothing, because she records only failed HTTP requests. She starts rechecking her own listings tool for bugs.

The assistant uses programmatic tool calling with `claude-opus-5-6`, meaning Claude writes code that runs through the code execution tool (`code_execution_20260120` or later) and calls her tool from there. One error in this setup, `invalid_tool_input`, is reported within the response itself. It is the value of `error_code` on the `code_execution_tool_result` error block, and it signals that invalid parameters were passed to the code execution tool.

To catch it, her handler should examine each `code_execution_tool_result` block for that `error_code` and log it. The code execution tool's error reference covers how to resolve it. By contrast, a `tool_choice` that names a tool lacking `"direct"` in `allowed_callers` does arrive as an HTTP 400.